# Design note: data types for spend limit increase requests

Our client will deserialize responses from Get Spend Limit Increase Request, a beta organization endpoint of the Claude API. The types below follow Anthropic's example 200 response, so they cover the shapes that it shows and may not cover every variant.

**Request record.** The outer object needs fields for `id`, `type`, `status`, `period`, `created_at`, `resolved_at`, `resolution`, `actor`, `resolved_by` and `spend_summary`. Its `type` is `"spend_limit_increase_request"`.

**User actor.** One type can serve both `actor` and `resolved_by`. Each has `type` `"user_actor"`, plus `name`, `email_address`, a boolean `deleted`, and a `user_id` like `"user_01WxYzAbCdEfGhJkMnPqRsTu"`.

**Spend summary.** The `spend_summary` object gets its own type with `spend_limit_id`, `amount`, `currency`, `period`, `period_to_date_spend`, `actor`, `scope`, `source` and `auto_raise`. The names `actor` and `period` appear both here and on the outer object, so flattening the two levels into one record would cause collisions.

**User reference.** Inside the summary, `scope` and `source` are smaller than a user actor. Each carries only `type` `"user"` and a `user_id`, so they need a separate type.

**Auto raise.** The `auto_raise` object in the summary has three members: the timestamp `expires_at`, the nested object `reverts_to`, and `spend_limit_increase_request_id`.

```json
"auto_raise": {
  "expires_at": "2019-12-27T18:11:19.117Z",
  "reverts_to": {
    "amount": "50000",
    "type": "amount"
  },
  "spend_limit_increase_request_id": "spend_limit_increase_request_id"
}
```

Because `reverts_to` is an object with its own `type`, we model it as a nested type instead of a plain amount.